**Getting a 400 when I archive a federation issuer. Why?**

Check whether a live federation rule still references it. In Claude Platform's Workload Identity Federation, a rule binds an issuer to a service account, and the Admin API returns `400` if you archive either one while a live rule points at it. Archive the rule first, then the issuer or service account.

In the Python SDK, with an `org:admin` OAuth token, the order looks like this:

```python
client = anthropic.Anthropic()

client.organization.federation.rules.archive("fdrl_01ABCDEFabcdef0123456789XY")
client.organization.federation.issuers.archive("fdis_01ABCDEFabcdef0123456789XY")
```

To find the rules that use a given issuer, call `client.organization.federation.rules.list()` with `issuer_id` set to its `fdis_...` ID. Every live rule that references the issuer must be archived before the issuer can be.